**Q: A colleague handed me the eval for a Claude feature I own. The harness code looks tidy. How do I tell if the eval is any good?**

Look past the harness and check two things yourself. First, read the input examples and ask whether you can say "yes, those are the cases I care about." Second, read the grades given to the outputs and ask whether you can say "yes, that's measuring the right thing."

For an eval of a Claude-powered app, those two answers matter much more than its exact shape, whether that is a Python script, a CLI or a pytest suite. The `/claude-api build-eval` workflow in the `claude-api` skill reflects this priority: its two required sign-offs cover the inputs and the grading method.